The Motherboard connector runs every request from Claude under the user's own Motherboard account and role. As a result, Claude sees only what that user is allowed to see in Motherboard, the service knowledge platform for field service teams. The existing Motherboard permissions carry over to Claude, so connecting the two does not show the user records beyond their own access.